**One workspace, role, or cloud account per CVP tier**

When a company holds approval for several levels of elevated cyber access to Claude, those grants should not be pooled in one place. Each counts as privileged access and gets a container to itself, which can be a workspace, a role, or a cloud account. A Claude Enterprise organization, for instance, would use one role for its Red Team Access and another for its Defense Access. This is Anthropic's guidance for organizations with multiple Cyber Verification Program tiers.